**To cut latency, I fire each strict tool as soon as its block closes in the stream. A closed block is validated, so that's safe, isn't it?**

It isn't. With streamed strict tool calls in the Claude API (tools defined with `strict: true`), two conditions must both hold before you run anything: the stream ended with `message_stop`, and the stop reason is `tool_use`. Any other stop reason, or an `error` event, means the final call might be incomplete. In that situation even a block that closed, having received its `content_block_stop` event, is unsafe to execute. Since you learn how the stream ends only after those blocks close, collect the calls as they arrive and dispatch them once both conditions are confirmed.